**Which encoding an MCP server may use for round-trip state**

Any format is allowed for the state that an MCP server passes through a client between round trips. Serialized binary, an encrypted JWT, base64-encoded JSON or plain JSON all qualify, because the value is a string that has meaning to the server alone and is opaque to the client. Whatever encoding is chosen, the server MUST always validate the value when a client sends it back. Model Context Protocol proposal SEP-2322 (Multi Round-Trip Requests, created 2026-02-03, status Final) defines this string as the `requestState` field of an `InputRequiredResult`, the server's incomplete response.